Scalable Capital's plugin in the Claude marketplace lists tools for researching securities and watching the market. These include:

```
get_security_quote
get_security_chart
get_security_news
add_watchlist_item
create_price_alert
```

The first three, named for quotes, charts and news, fit the plugin's stated aim of letting users research securities and review market information. The last two match its ability to manage watchlists and price alerts.